**Quick check before I pick a model: is preserved thinking just for Opus, or does Haiku get it too?**

Haiku gets it, by way of `claude-haiku-5-5`. Preserved thinking determines whether a Claude model can use a thinking block that you send back from an earlier turn, and its status is stable. Nine model IDs support it, across five families:

- Fable: `claude-fable-5-2` and `claude-fable-5-1`
- Mythos: `claude-mythos-5-2` and `claude-mythos-5-1`
- Opus: `claude-opus-5-6` and `claude-opus-5-5`
- Sonnet: `claude-sonnet-5-6` and `claude-sonnet-5-5`
- Haiku: `claude-haiku-5-5`

On these models, the earlier thinking blocks that Claude can use stay in context and are billed as input.